For Claude to see slides, charts and designs shared during a meeting, a user of the Granola plugin has to have one feature turned on, and that feature is Snapshots. The Granola listing in the Claude Marketplace ties this visual material to the setting being on. Among the listing's suggested prompts is one about a slide: "What was on the roadmap slide in Tuesday's planning meeting?" Granola itself is an AI notepad for meetings.